Zoho Books, as described in the connector map of Anthropic's Small Business plugin, is a ledger connector holding invoices, estimates, sales orders, expenses, purchase orders, customer payments, bank and cash account balances, contacts with a 1099 flag and the organisation record. It has no bill object, bank-transaction feed, journals or report endpoints (P&L, cash flow, aging), so a skill needing those asks for the export and says so. The map lists NetSuite as a full ledger via reports and SuiteQL, and QuickBooks as a full ledger with documented report traps.